After a week of trying out a new office phone setup, an IT technician has a pile of recorded test calls. She wants to remove some, change the automatic deletion field on others, and change the status of one.

In the Zoom Phone API, each of these jobs addresses a single call recording by its `recordingId`. The partner-built Zoom plugin in anthropics/knowledge-work-plugins lists them in its Phone reference under the Recordings tag:

```
DELETE /phone/recordings/{recordingId}          deleteCallRecording
PATCH  /phone/recordings/{recordingId}          UpdateAutoDeleteField
PUT    /phone/recordings/{recordingId}/status   UpdateRecordingStatus
```

DELETE removes the call recording. PATCH on the same path updates the auto delete field. The status update differs in two ways: it uses PUT, and its path ends in `/status`. Scope names are defined per operation, so the reference advises checking the Zoom API Hub operation page for the exact scopes before implementation.